# How to set the model, effort, and fast mode for new sessions in agent view

Agent view (`claude agents`, research preview) is the Claude Code screen for background sessions. The dispatch input at the bottom starts new sessions, and it also accepts three commands that control what later sessions start with. `/effort`, `/fast`, and a bare `/model` need Claude Code v2.1.299 or later.

1. **Pick a model.** Type `/model <name>`, such as `/model opus`, and press `Enter`.
2. **Pick an effort level.** Type `/effort` followed by `low`, `medium`, `high`, `xhigh`, or `max`.
3. **Turn fast mode on or off.** Use `/model` first to select a model that supports fast mode, then enter `/fast on`. `/fast off` disables it.
4. **Confirm fast mode.** Read the hint under the dispatch input, not the agent view header. A dispatched session starts in fast mode only if fast mode is available to you.
5. **Dispatch.** Type the task and press `Enter`.

```text
/model opus
/effort high
refactor auth
```

Any of the three commands typed alone shows a list to choose from. To undo a choice, pass `default` as the value, as in `/effort default`.

Ultracode is the exception among effort settings, because the dispatch input rejects `/effort ultracode`. Open agent view from your shell with the flag instead:

```bash
claude agents --effort ultracode
```

These choices apply to sessions dispatched afterward. They stay with the agent view window where you typed them, and Claude Code doesn't save them to a settings file.